Documents, calendar entries, customers and tickets, services with alerts and runbooks, a code directory, and a memory store are the kinds of data covered in the freeform breakout of Anthropic's Agent SDK workshop. Each kind corresponds to one tool category, for a total of six. In the same order, the category names are `knowledge`, `schedule`, `support`, `ops`, `code` and `memory`, and the workshop lives in the anthropics/agent-sdk-workshop repository.